The Zoom Rooms API reference (`rooms.md`) in the partner-built Zoom plugin of anthropics/knowledge-work-plugins states how it was produced and what it is for. Its HTTP methods and paths are generated from the `paths` object of the official Zoom API Hub document. The file is meant for endpoint discovery and inventory. It directs readers to the rest-api skill's `../examples/` folder for orchestration patterns and says that folder is not the canonical source of path names.